**Q: I edited a plugin under `.claude/skills/` in my worktree, but the Claude Code session that I started there from the desktop app seems to run the unedited version. What's going on?**

The session may be reading a different copy. When you start a Claude Code session from the desktop app in a worktree, a repository plugin can load from the `.claude/skills/` directory of the main checkout instead of the one in the worktree. Edits that exist only in the worktree wouldn't appear in that case, and a plugin that exists only there might not load. Compare the two directories to see whether the main checkout's copy matches the behavior you're getting.